**Is there special if/else syntax in Agent Skills for loading a file only under certain circumstances?**

The pattern Anthropic calls "conditional details" relies on ordinary Markdown. You write the basic content directly in `SKILL.md`, the Skill's main instruction file, and put each advanced topic in a separate file behind a link whose label states the condition. From the DOCX example:

```markdown
For simple edits, modify the XML directly.

**For tracked changes**: See [REDLINING.md](REDLINING.md)
**For OOXML details**: See [OOXML.md](OOXML.md)
```

The bold "For ..." label says when the file is relevant. Claude reads `REDLINING.md` or `OOXML.md` only when the user needs those features, so a simple edit proceeds from the inline instruction without loading either file.